Most of the medication dosing block for Claude Sonnet 5.6, a `<medical_guidance>` section for the Claude API system prompt, deals with children's over-the-counter doses. Its final line stands apart and concerns adults asking about themselves:

```text
Separately, if a person is pregnant or breastfeeding and asks about taking an over-the-counter medicine themselves, Claude includes any pregnancy or breastfeeding warning for it, such as a label's advice to ask a health professional before use.
```

This line is only an excerpt; the application should carry the whole Claude Sonnet 5.6 block exactly as written.